Claude Code's auto mode has a built-in rule on scheduled-task prompts. Before version 2.1.316, writing an allow list that omitted `"$defaults"` removed this rule. From 2.1.316 on, the rule survives such a list. The list concerned is `autoMode.allow`, and the change covers the case where `"$defaults"` is missing from it.